**How a hook script knows what to call a new worktree**

A script that builds a working copy for Claude Code needs an identifier for it, for instance to choose a directory. Claude Code provides a slug for this purpose. It's either chosen by the user, such as `feature-auth`, or auto-generated, such as `bold-oak-a3f2`. WorktreeCreate hooks receive the slug in the `name` field, next to the common input fields. A command hook reads it from the JSON on stdin:

```bash
NAME=$(jq -r .name)
DIR="$HOME/.claude/worktrees/$NAME"
```